**Per-origin cache, per-principal verification in MCP webhooks**

Two scopes apply when an MCP server verifies a webhook receiver through published consent. The fetched file may be cached once per origin, for a limited time and in line with HTTP caching headers. The verified status, however, is stored for each `(principal, url)` pair, as with the handshake, allowlist and out-of-band methods. The MCP Events extension (SEP-3415, Final, created 2026-10-05) also has the fetch go through the SSRF-hardened path that deliveries use. The file in question is the receiver's `/.well-known/mcp-webhook-receiver.json`.